How many questions per turn in the employment-legal cold-start interview?

Two to three at most, and subparts count. The cold-start-interview skill of the employment-legal plugin in anthropics/claude-for-legal defines the limit as 2-3 answerable prompts per turn, so a single question with 5 subparts is treated as 5 questions. Its practical test is whether the user can answer without scrolling: if the questions don't fit on one screen, there are too many. Where possible, Claude is told to prefer structured tap-through questions, because those require neither scrolling nor typing.